**Q: Say our site hits an unanticipated problem. Under a protocol built with Anthropic's clinical-trial-protocol skill, who gets told, how quickly, and what do we write down?**

Protocol Section 8.4, as the skill in anthropics/life-sciences lays it out, sets three reporting paths. The sponsor is told within 24 hours. The IRB is told within the timeframe that the IRB itself specifies, typically 5-10 days. Whether FDA reporting is required is the sponsor's determination. The documentation has five parts: a description of the problem, an analysis of how it meets the unanticipated problem criteria, the actions taken to prevent recurrence, the impact on the research and participants, and any protocol amendments or corrective actions implemented.